**How many places do I have to patch for the `group_type` change in Anthropic's Admin API? I fixed the organization rate limits already.**

Three in total, so two remain. Claude API version `2026-10-21` stopped returning `group_type` in each of these:

- organization rate-limit entries
- workspace rate-limit entries
- the response to setting a workspace's rate limits

The replacement is the same everywhere: `group.type`, with a dot where the underscore used to be. Your organization code is done, which leaves whatever reads a workspace's rate-limit entries and whatever inspects the response after setting them. The change applies to requests whose `anthropic-version` header, the date that selects the API version, is `2026-10-21`.